**Read-before-edit check (Claude Code Edit tool)**

The read-before-edit check belongs to the Edit tool in Claude Code. It requires Claude to have read the file in the current conversation before changing it. A read that was cut short with a `PARTIAL view` notice does not satisfy the check. How strictly it applies depends on the model. Claude Opus 4.6, Claude Haiku 4.5, and older models always require the read. Newer models can edit an unread file when two conditions hold: reading it wouldn't need a permission prompt, and the Read tool is available.